Months after launch, a database administrator named Ingrid sees that the table holding agent transcripts only ever grows. She had assumed that old conversations would age out.

The table belongs to `PostgresSessionStore`, the Postgres reference adapter for the Claude Agent SDK for Python, which never deletes rows on its own. Expiry is left to whoever operates the database. One option is a scheduled statement keyed on `mtime`, the `bigint` column that holds a timestamp in epoch milliseconds:

```sql
DELETE FROM claude_session_store WHERE mtime < $cutoff
```

The other option is to partition the `claude_session_store` table by `mtime`. With either approach, the cutoff is chosen according to the operator's own compliance requirements. Ingrid schedules the `DELETE`. Because the adapter is a reference implementation, not maintained as production code, this retention job is part of her team's work.